**Worked example: predicting the CCU count for US-only inference**

A batch of documents is processed with Claude Opus 5.5 on Claude Platform on AWS: 10 million base input tokens and 2 million output tokens, with no negotiated discount. The goal is to predict what AWS will show.

The answer is expressed in Claude Consumption Units (CCUs). A CCU is a unit of measure used solely for Marketplace Platform invoicing; customers on Claude Platform on AWS or Claude in Microsoft Foundry are invoiced in CCUs instead of per MTok (million tokens). The per-MTok prices still drive the result, because Anthropic first rates usage in USD at its standard per-model, per-feature rates, then applies any negotiated discount, and converts last at $0.01 USD per CCU.

Claude Opus 5.5 costs $4 / MTok for base input and $20 / MTok for output. For Claude 4.6 and later models, `inference_geo: "us"` applies a 1.1x multiplier, while the default, `inference_geo: "global"`, uses standard pricing.

```python
standard_usd = 10 * 4 + 2 * 20         # $80
us_usd = standard_usd * 1.1            # $88 with inference_geo: "us"

global_ccu = round(standard_usd / 0.01)  # 8000
us_ccu = round(us_usd / 0.01)            # 8800
```

Leaving the default in place yields 8,000 CCU, and US-only inference yields 8,800 CCU.

This job won't have a row of its own on the AWS bill, where all Claude Platform on AWS usage is one CCU line item. AWS Cost Explorer likewise shows aggregated CCUs. To see costs broken down in real time, open the Claude Console through the AWS Console.